Omar's application relays messages between two agent sessions in an overnight build pipeline. Both sessions run without stopping to ask for permission, and he wants a message from one to reach the other while nobody is at the keyboard.

The Claude Agent SDK for TypeScript lets his host describe the sender. Version 0.3.234 allowed a peer `origin` injected by the host to declare the sending session's permission class in the `fromMode` field. When the message is of the same class, it is delivered to a recipient that runs without asking.

Omar sets `fromMode` on the peer `origin` that his host attaches to each relayed message, giving the permission class of the session that sent it. The field is optional, it applies to origins injected by the host, and the delivery it enables is for same-class messages.